# Identifier guide for the Claude Tag Slack channel data source

Several kinds of identifier appear in the `anthropic_beta_claude_tag_slack_channel` data source of the Anthropic Terraform provider (public beta). Their prefixes tell them apart.

| Field | Starts with | Identifies |
|---|---|---|
| `id` | `slch_` | The channel object |
| `slack.workspace_id` | `T`, as in `T0123ABCD` | The workspace, in Slack's terms |
| `slack.channel_id` | `C` or `G`, as in `C0456EFGH` | The channel, in Slack's terms |
| `settings.environment_id` | `env_` | The environment that Claude's sessions run in |
| `settings.environment_id` | `ccpool_` | A self-hosted runner pool |

The `environment_id` setting appears twice because a single field carries either kind of value.

The `find_one_by` argument works with Slack's identifiers only. Its required member, `slack_workspace_id`, expects the kind of value found in `slack.workspace_id` and not the workspace object's `id`. Its optional member, `slack_channel_id`, expects the kind of value found in `slack.channel_id`, so the channel object's `slch_` identifier does not belong there. When `slack_channel_id` is given, `data` holds just that channel, and it holds nothing if the channel is not set up for Claude Tag.

One further fixed string accompanies these lookups. The value `experimental-claude-tag-2026-10-21` always goes out in the `anthropic-beta` header. The optional `betas` list on the data source is for other header values, which are sent along with that one and with the provider's own `betas`.